Darnell runs a nightly batch job that summarizes thousands of maintenance tickets with Claude. He does not want the job's calls adding to the trace data that his team reads each morning, and he has been filtering the entries out afterward with a script.

The job is a C# program built on `Anthropic.Foundry`, the Foundry package of the Anthropic C# SDK, so the tracing can be switched off at its origin. When version 0.8.0 added native OpenTelemetry tracing on 2026-10-14, it came with two ways to disable it. One was to initialize the client with this option:

```
OpenTelemetry = false
```

The other was to set this value:

```
ANTHROPIC_OPEN_TELEMETRY=false
```

Either one was enough. Darnell can choose the client option if he is editing the initialization code anyway, or the `ANTHROPIC_OPEN_TELEMETRY` setting otherwise.